**Q: How do I let Claude Code cloud sessions push to a GitHub organization we haven't linked, under the unified HIPAA configuration?**

Link it at **Organization settings > Git providers** in your Claude Enterprise organization. Three conditions have to hold:

- GitHub is turned on under **Organization settings > Connectors** when you make the link. Applying the configuration turns it off.
- The person who makes the link is an owner of that GitHub organization.
- The GitHub organization has the Claude GitHub App installed, with access to each repository that sessions push to.

Pushes to public github.com repositories are still refused. Your Business Associate Agreement doesn't cover data that leaves cloud sessions through GitHub, so review your network policy first.